Otter's MCP Server, which is listed as Otter.ai in the Claude marketplace, offers three tools. Their names are:

```
get_user_info
search
fetch
```

The server integrates with Otter.ai's meeting intelligence platform, and the marketplace listing describes it as letting users search meeting transcripts, retrieve conversation records and extract insights.